**How Anthropic describes Claude's place in university learning**

Anthropic's stated position on AI in education carries a condition. The company believes AI can fundamentally transform education for the better, but only if educators and higher education institutions lead the charge. It lists three commitments to responsible AI in higher education. The first is to ensure equitable access, by partnering with institutions so that AI-enhanced education is accessible to all students regardless of background. The second is to protect privacy and ensure security. The third is to provide transparency, which Anthropic explains as honestly sharing what Claude can and can't do.

Two descriptions on Anthropic's higher education page explain how Claude is meant to treat academic thinking. Under the phrase "built for university rigor," Anthropic says that Claude engages with complexity without simplifying it away, whether a user is synthesizing sources for a literature review or working through a problem. In Anthropic's account Claude pushes back, asks follow-up questions, and helps people develop arguments they couldn't have reached alone.

The other description concerns learning mode, which Anthropic compares to a good tutor. In this mode Claude asks questions that help users find the answers themselves. Anthropic sees a different benefit for each group: students develop transferable skills, while faculty gain a thinking partner who can hold the thread of a long research conversation.

Anthropic also points students, educators, and administrators to four resources from Anthropic Academy. Their titles are "AI Fluency for students", "AI Fluency for educators", "Teaching AI Fluency", and "AI Fluency: Framework & Foundations".